Anthropic's Frontier Deployed Engineer Residency, the opening program of Claude Frontier Academy, trains software engineers to build and deploy systems with Claude. Its goal, as Anthropic states it, is agentic systems that change how a business runs. The changes Anthropic has in view range from faster, redesigned processes to new products and services.